The only developer at a museum looks after its ticketing application. Her code checks flag many things that have nothing to do with the languages she uses, and the useful warnings are hard to find among the rest.

The `configure-codacy` skill in the Codacy plugin for Claude Code is meant for this. It tailors Codacy configuration to a project through four activities: discovering the project's stack, enabling the right tools and patterns, running analysis, and reducing noise. The stack is the set of technologies the project is built on, and discovering it is what lets the configuration match the application. Noise reduction includes disabling irrelevant or noisy patterns, which speaks to her crowded list of warnings. She adds the Codacy plugin from the Claude marketplace and asks Claude Code to configure Codacy for the ticketing project.